The Microsoft 365 connector for Claude Desktop in Claude for Government uses delegated Microsoft Graph permissions, which let an application act for a signed-in member within what that member can already do. Each member signs in individually, so Claude reaches only content that person can open in Microsoft 365. The agency's permissions, sharing rules, and Conditional Access policies keep applying without change. Granting `Files.Read.All`, for instance, exposes the files the signed-in member can open, not every file in the tenant.